A game developer named Jonas wants testers to try an early build of his level-editing server before the stable release, and he is unsure how to label the early builds. For servers listed in the MCP Registry (the Model Context Protocol registry, currently in preview), the most strongly recommended version strings come in two kinds. One is the plain semantic version, such as `1.0.0`. The other is the semantic prerelease, which adds a suffix after a hyphen, as in `2.1.3-alpha`, `1.0.0-beta.1` or `3.0.0-rc.2`. Jonas can set `"version": "1.0.0-beta.1"` in `server.json` for the test build and publish `1.0.0` later. Order matters: a prerelease sorts before its regular version, so one published after `1.0.0` is not marked "latest".